**Create Federation Issuer request parameters**

The request body of the Claude API's Create Federation Issuer endpoint (`POST /v1/organizations/federation_issuers`), which registers an OIDC issuer for workload identity federation, defines five parameters. `issuer_url` and `name` are required. `check_jti`, `jwks` and `max_jwt_lifetime_seconds` are optional, and so is the `anthropic-version` header. A body that sets one optional parameter next to the required pair looks like this:

```json
{
  "issuer_url": "https://token.actions.githubusercontent.com",
  "name": "github-actions",
  "max_jwt_lifetime_seconds": 3600
}
```